Ten seconds is the most that one OpenTelemetry span delivery from the Claude API can take, with any resend counted inside that time. Two shorter limits apply to every individual request: the receiving endpoint must finish the TLS handshake within 5 seconds and return its response headers within 5 seconds. An endpoint that doesn't respond in time appears with the Timeout error for its telemetry destination in the Claude Console. These three values are the API's delivery timeouts.